**Team style guide: four conventions for Claude code in our .NET repository**

These rules apply to code that uses the Anthropic C# SDK. In each snippet, `client` is an `AnthropicClient` and `parameters` is the `Params` object for the method called.

**1. Walk whole lists with `Paginate`.** If a job needs every result on every page, it should not request pages itself. `Paginate` returns an `IAsyncEnumerable` and fetches further pages when they are needed.

```csharp
var page = await client.Messages.Batches.List(parameters);
await foreach (var item in page.Paginate())
{
    Console.WriteLine(item);
}
```

**2. Ask for upfront type checking by option.** The SDK doesn't check by default that a response is completely well-typed. Turn the check on for a single call as below, or for an entire client with `AnthropicClient client = new() { ResponseValidation = true };`.

```csharp
var message = await client
    .WithOptions(options => options with { ResponseValidation = true })
    .Messages.Create(parameters);
```

**3. Build chat clients in one expression.** `IChatClient` is the chat interface from `Microsoft.Extensions.AI.Abstractions`. Import `Anthropic` and `Microsoft.Extensions.AI`, and pass the model ID to `AsIChatClient` as a string.

```csharp
IChatClient chatClient = client.AsIChatClient("claude-opus-5-6")
    .AsBuilder()
    .UseFunctionInvocation()
    .Build();
```

**4. Hand remote MCP tools over through `ChatOptions`.** With `using ModelContextProtocol.Client;` from the MCP C# SDK, connect to the server, list its tools, and pass the options along with the prompt.

```csharp
McpClient learningServer = await McpClient.CreateAsync(
    new HttpClientTransport(new() { Endpoint = new("https://learn.microsoft.com/api/mcp") }));

ChatOptions options = new() { Tools = [.. await learningServer.ListToolsAsync()] };

Console.WriteLine(await chatClient.GetResponseAsync("Tell me about IChatClient", options));
```